Status `409` on a Claude Plugins API upload almost never means that the request stored its files. The next step depends on the error. With `plugin_name_taken`, begin by checking whether one of your own earlier attempts created the plugin. With any other `409`, use the failure table of the endpoint that was called, either Create a plugin or Create a version. This reading covers one request, and an SDK call can send several.